An irrigation advisor for farmers opens each chat with a plain Claude API call and asks for a comparison with the previous request only from the second message on. The developer reasoned that an opening message has nothing to be compared with, so it needs no special handling.

The flaw lies in how cache diagnostics, the feature that finds where two consecutive requests diverged, gets its data. The `diagnostics` object is the opt-in: the API stores a fingerprint only for requests that include it, and stores nothing for requests that omit it. The opening call left no fingerprint, so the second request has nothing to be compared against.

The fix is to send the object on every turn, the first included. Turn one passes `"previous_message_id": null`, and each later turn passes the `id` of the previous response.